**Do I really have to dig through old changelogs to find what's being phased out of MCP?**

There is one list for that. The Model Context Protocol (MCP) Deprecated registry, kept at `docs/specification/draft/deprecated.mdx`, is the single list of every feature in a Deprecated or Removed state. Despite its name, it covers Removed features as well.

A deprecated feature is listed with four details: the Specification Enhancement Proposal (SEP) that deprecated it, the revision in which it became Deprecated, its migration path, and its earliest removal. If your implementation uses a listed Deprecated feature, the entry tells you how to migrate and the earliest removal that you should migrate ahead of.